A conference-logistics app sets up stored tool logins for each event organizer, and once the event is over the team wants to retire that organizer's set. The app runs on Claude Managed Agents, where those logins sit in a vault, a container of credentials for MCP servers that sessions attach by ID. The Go SDK provides an archive call for vaults under its beta namespace:

```go
_, err = client.Beta.Vaults.Archive(ctx, vault.ID, anthropic.BetaVaultArchiveParams{})
if err != nil {
    panic(err)
}
```

`client.Beta.Vaults.Archive` takes three arguments: the context, the ID of the vault, and an `anthropic.BetaVaultArchiveParams` struct, passed empty here. The ID is the one returned by `client.Beta.Vaults.New`, so the app's end-of-event job looks up the value it saved for that organizer and passes it in.